**List Telemetry Destinations with curl on the Claude API**

List Telemetry Destinations, a beta organization endpoint of the Claude API, is called at `https://api.anthropic.com/v1/organizations/telemetry_destinations`. The curl command sends two headers: `anthropic-version` set to `2026-10-21`, and `Authorization` with the value of `$ANTHROPIC_API_KEY` as a bearer token. With no query parameters, it returns the first page of the organization's destinations.

```bash
curl https://api.anthropic.com/v1/organizations/telemetry_destinations \
    -H 'anthropic-version: 2026-10-21' \
    -H "Authorization: Bearer $ANTHROPIC_API_KEY"
```